**Pruning stale tasks with the TypeScript Claude Agent SDK**

A client may still display a task that cannot be found or is no longer running. Asking to stop such a task has counted as a success since release 0.3.163 of the Claude Agent SDK for TypeScript, for both `not_found` and `not_running`, so the client can reliably remove the stale entry. The control request with this behavior is `stop_task`.